One spreadsheet tab titled "outbound hosts" is all that a parcel-locker startup keeps for its fault-diagnosis agent. Entries never quite match the firewall log, since the tab treats the whole deployment as a single machine.

A self-hosted Claude Managed Agents deployment has three separate origins of outbound traffic, and each deserves its own tab.

- **The server** connects only to a fixed set of destination types, such as its inference provider (the service answering model calls), its database, and the MCP servers and Git hosts that you allow.
- **The egress gateway**, if you run it, connects to the hosts that you list for it and sends them the credential values that you store for them.
- **Workers**, the programs that run the agent's shell and file tools, have whatever network access you allow their container, VM, or other sandbox.

The server's destination list says nothing about the other two.